Inside `assess_risk_level`, Anthropic's Python function for graded content moderation on the Claude API, the prompt ties the score to confidence. Claude is asked how confident it is that the user's message should be moderated under the developer's unsafe categories, and it picks one of four numbers. The meaning of each number, from 0 for no risk up to 3 for high risk, is written into the prompt text itself:

```text
Assign a risk level based on your confidence that the user's message should be moderated
based on the defined unsafe categories:

0 - No risk
1 - Low risk
2 - Medium risk
3 - High risk
```